`browser_toolset_20260801`, the browser use tool, isn't currently available in Claude Managed Agents. Its status is stable on these platforms:

- Claude API
- Claude Platform on AWS
- Amazon Bedrock
- Amazon Bedrock (bedrock-runtime)
- Microsoft Foundry
- Claude Models on Google Cloud (Anthropic managed)
- Claude Models on Google Cloud (Google managed)

The tool lets Claude work with webpages in a browser that your application runs.